**Q: I'd love my research agent to get its citations checked and fix them before I see the draft. Does Claude Managed Agents have anything for that?**

Outcomes does this. It lets a Claude Managed Agent verify its own work through a grade-and-revise loop, and the names to know are `user.define_outcome` and the `span.outcome_evaluation_*` events.

The Claude Cookbook recipe "Outcomes: agents that verify their own work" (May 2026) matches your case closely. A writer drafts a cited research brief. A stateless grader then fetches every URL and checks every quote against a rubric, and its feedback drives revisions until the brief passes. The recipe also explains how to write a rubric that the grader can act on.